*My logger for Claude Managed Agents stores only each event's type and timestamp. Am I throwing away anything useful?*

Yes, since some events carry metadata beyond the status change itself. Three are worth keeping in full:

- `session.status_idle` has `stop_reason`, which says why the session stopped and what type of action you need to take next.
- `span.model_request_end` has `model_usage`, the token counts used for cost tracking and efficiency analysis.
- `agent.thread_context_compacted` has `pre_compaction_tokens`, which shows how much was squeezed when the conversation history was summarized to fit context.

With only type and timestamp, your logs record that a session went idle or was compacted, but not why it stopped or how much was condensed.